The Statement of Compliance is one of the pieces Claude is told to write in the protocol foundation step (Step 2) of the clinical-trial-protocol skill, part of Anthropic's anthropics/healthcare repository. Its length target is about 50 lines. It must say that the trial will be conducted in compliance with the protocol, with International Conference on Harmonisation Good Clinical Practice (ICH GCP), and with applicable state, local and federal regulatory requirements. Two template statements are supplied, and one of them is to be selected.